# Worked example: from scattered comments to an Excel workbook in Claude

A product manager wants to know what customers have been saying lately. The support conversations are in Intercom, and she also has an NPS (Net Promoter Score) survey export and notes from six user interviews.

She begins in the Claude app under Settings > Connectors, where she enables the Intercom connector. A connector lets Claude reach a tool that holds support and feedback data, so Claude can now pull the last 90 days of conversations. She attaches the survey and interview files to the chat.

Her prompt lists those three sources and poses her questions: which issues recur across them, whether differently worded requests share one underlying need, which complaints read as most urgent, and what deserves priority as opposed to being noise. It ends with a specification for the file:

```text
Create a data workbook (Excel) organizing all the feedback by theme with
filters so I can dig into specific issues. Include the source for each piece
of feedback (Intercom, NPS, or interview) and use professional formatting
with frozen headers
```

Claude reads the whole collection at once, identifies recurring themes and pain points across hundreds of comments, and returns a workbook that turns those comments into something the team can act on.

After reviewing the first version, she wants a more visual file. Claude responds to design language and quality cues, so her follow-up is specific:

```text
For the spreadsheet, add charts to visualize trends, comparison tables,
and callout boxes for key insights.
```

For an accompanying document, she could give similar direction on typography, color schemes and tighter formatting.